Zoom Rivet is Zoom's official API client library. According to the OpenAPI reference in the partner-built Zoom plugin for Claude (anthropics/knowledge-work-plugins), Zoom recommends using Rivet instead of its outdated OpenAPI specifications, which are deprecated and cover only part of the API. The library is distributed as the npm package `@zoom/rivet` and is installed with one command:

```bash
npm install @zoom/rivet
```